An ed-tech company's tooling team wants two things from its Claude Code and Cowork usage: events arriving in its own monitoring stack as work happens, and complete conversations to read during later retrospectives. The team is debating which single pipeline to build.

Two mechanisms divide this work. OpenTelemetry (OTEL) logging for Cowork and Claude Code streams per-event telemetry to infrastructure that the team runs, as activity occurs. The Compliance API retrieves retained per-session transcripts of Claude Enterprise sessions from Anthropic after the fact. OTEL can capture prompts and responses too, but Anthropic recommends the Compliance API for retrieving the content of Cowork and Claude Code sessions.

The team can use OTEL for live monitoring and the Compliance API for retrospectives. Both share organization and user identifiers, so their records can be joined on those.